Sunniva looks after two MCP servers that are offered as Claude connectors. One serves public weather data and never asks anyone to log in. The other, a trip-planning server, uses lazy authentication. Her manager asks her to make both of them connect customers' staff without approval screens.

Only one of them is a candidate for Enterprise Managed Auth, the feature on Claude Team and Enterprise plans that lets an organization connect its users without individual OAuth consent. It works with lazy authentication, so the trip-planning server can support it once it meets the prerequisites, such as implementing MCP authorization with Protected Resource Metadata discovery. It doesn't apply to authless servers, which rules out the weather server. Sunniva scopes the project to the trip-planning connector alone.